embed-signing-in-your-app is the Propper plugin's skill for building e-signature into an application. Propper is listed in the Claude marketplace for creating, sending and tracking agreements. The skill covers authenticating against the API, creating an agreement and placing fields from code, and letting a user sign inside the application's own UI instead of leaving for email.